**We're building a clinical intake agent under HIPAA. Can we turn on strict mode for our Claude tools, or is that off limits?**

You can use it. Strict tool use, enabled by `strict: true` on a tool definition, is HIPAA eligible. It comes with one firm condition: protected health information (PHI) must not be included in tool schema definitions.

In practice, each tool's `input_schema` should describe the shape of the data in generic terms, such as a string field for a name or a date field for an appointment, without embedding any real patient's details. Patient information belongs in message content, meaning the prompts you send and the responses Claude returns, where HIPAA safeguards protect it.